The reviewing model call in the Claude Cookbook evaluator-optimizer recipe (December 2024) sees both what was asked and what was produced. Its prompt labels the two parts `Original task:` and `Content to evaluate:`, placed after the evaluator instructions. A verdict is taken from the reply's `<evaluation>` tag and comments from its `<feedback>` tag, and they are handed back as a tuple in that order. The Python function responsible is `evaluate`, whose parameters are `prompt`, `content` and `task`.

```python
full_prompt = f"{prompt}\nOriginal task: {task}\nContent to evaluate: {content}"
```

```python
evaluation, feedback = evaluate(evaluator_prompt, result, task)
```